At a game studio, a developer wrote a nightly job that exports employees' Claude chats and flags any that break the studio's usage rules. The report arrives each morning, hours after Claude has already answered every flagged prompt. Running the job more often only shortens the delay.

The gap comes from timing. The Compliance API, which retrieves chats and other records for Claude Enterprise organizations, acts after the fact. Inference hooks act inline, before inference runs. When a user submits a prompt, Anthropic sends the conversation transcript to the organization's AI security server, an HTTPS service that the organization or its vendor operates, and waits for an allow or deny verdict. The verdict timeout is configurable and defaults to 5 seconds. A denied request never reaches the model, so moving the studio's rules into that server applies them before Claude responds. Inference hooks are available only to Claude Enterprise organizations.